**Q: What exactly happens when Claude tries a tool I didn't list in `allowed_tools`? Using `ClaudeAgentOptions` in Python.**

The request moves on to your other permission settings. In the Claude Agent SDK for Python, `allowed_tools` is a permission allowlist, and it splits tools into two groups:

- **Listed tools** are auto-approved.
- **Unlisted tools** remain available to Claude and fall through to `permission_mode` and `can_use_tool`, which make the decision.

```python
from claude_agent_sdk import ClaudeAgentOptions

options = ClaudeAgentOptions(allowed_tools=["Read", "Write"])
```

Here Read and Write are approved automatically. Should Claude reach for Edit or Bash, the omission alone does not hide or remove those tools, and the outcome depends on `permission_mode` and `can_use_tool`. When a tool must be blocked, `disallowed_tools` is the option to use.